# Questions about Claude models whose thinking is always on

**Can a request switch thinking off?**
No. An always-on model on the Claude API answers `thinking: {"type": "disabled"}` with a 400 `invalid_request_error`:

```text
"thinking.type.disabled" is not supported for this model. Use "thinking.type.adaptive" and to minimize thinking, set "output_config.effort" to "low".
```

Leaving out the `thinking` field clears the error and gives adaptive thinking. The C# and Go SDKs spell the field `Thinking`.

**What reduces cost or latency instead?**
A lower effort level does. Effort is set in `output_config.effort`, and `low` minimizes thinking:

```json
{
  "output_config": {"effort": "low"}
}
```

**Is a setting needed to keep thinking text out of responses?**
Always-on models omit the thinking text by default, so hiding it takes no change.

**Would `between_tools` work as a substitute?**
Claude Sonnet 5.5 is the single model that takes `thinking: {"type": "between_tools"}`. Every other model returns a 400 `invalid_request_error` that begins `"thinking.type.between_tools" is not supported for this model.` Drop the field or send a value the model accepts, and rely on `low` effort where thinking is always on.

**Why does Claude Mythos Preview word its error differently?**
Among always-on models, Claude Mythos Preview alone accepts extended thinking, which is the `enabled` type with `budget_tokens`. Its rejection of `"disabled"` mentions that option:

```text
"thinking.type.disabled" is not supported for this model. Thinking defaults to adaptive mode when not specified; use "thinking.type.enabled" with "budget_tokens" for extended thinking.
```

The fix on Claude Mythos Preview matches the other always-on models: omit `thinking`.